**One person to curate shared tools**

Dmitri is a platform developer at a fintech startup. He maintains the skills and plugins that colleagues share in their Claude Enterprise organization, yet each update goes through an Owner, who makes the change for him.

The Libraries admin permission on a custom role is built for this work. At "Can manage," Dmitri can add, edit, and remove organization-shared skills, plugins, and connectors. That level also includes directory management, which covers submitting and managing directory listings.

Teammates who just need to see what exists can have "Can view," which shows organization plugins and skills, marketplaces, publish requests, and connectors. For them the Plugins & skills page is read-only, with no approving or denying publish requests.

The Owner chooses the level on the role's Permissions tab in Organization settings > Roles, assigns Dmitri's group, and sets his role to "Custom."